Agent Proxy, the network layer of Claude Tag, falls back to the network access setting of the channel's environment when no domain entry (an allow or block rule for hosts) or credential matches a request. The environment is the sandbox that Claude works in. One exception applies: if an entry names the host and allows only some methods, which is the default, or only some paths, Agent Proxy refuses unmatched requests to that host. The Claude Tag API for entries is in beta, for Claude Enterprise organizations only.